An ellipsis (`...`) after a sample element in an XML template signals to Claude that the element repeats. Anthropic's sales-report prompt places it after the sample `<product>`, `<region>` and `<item>` elements, as here:

```xml
<action_items>
    <item>Action item.</item>
    ...
</action_items>
```

In that example, Claude returned three products, three regions and three action items, and each one kept the structure of its sample element.